Noisy, keyword-only triage is what Launch Radar (anthropics/claude-for-legal) falls back to when no risk calibration exists. There are two ways to avoid that before the first scan. One is to run `/product-legal:cold-start-interview`, which fills in the calibration; the other is to write a CLAUDE.md by hand containing "Usually blocks / Usually requires work / Usually FYI" tables. The calibration is read from `../../product-legal/CLAUDE.md` by the template's `risk-classifier` worker.